**Q: I've built a few Claude Code plugins. As I recall, Anthropic's enterprise-devops example points to its bundled MCP server scripts with a plugin-root variable instead of fixed absolute paths. Is that so?**

It is. The `.mcp.json` file in the advanced example of the plugin-structure skill (plugin-dev plugin, anthropics/claude-plugins-official) builds each script path from `${CLAUDE_PLUGIN_ROOT}`, the variable that the skill's README presents for portable path references. The `kubernetes` server shows the form:

```json
"command": "node",
"args": ["${CLAUDE_PLUGIN_ROOT}/servers/kubernetes-mcp/index.js"]
```

The other two servers follow it, with `${CLAUDE_PLUGIN_ROOT}/servers/terraform-mcp/main.py` and `${CLAUDE_PLUGIN_ROOT}/servers/github-actions-mcp/server.js`. All three scripts live in the plugin's own `servers/` directory.